**Exercises with solutions: reading a Managed Agents session stream in Rust**

These problems use the beta Managed Agents methods of Anthropic's Rust SDK for the Claude API. All three refer to this skeleton, which reads a session's server-sent events:

```rust
let events = client.beta().sessions().events();
let mut stream = events.stream(&session.id).await?;
while let Some(event) = stream.try_next().await? {
    // match on the event; run custom tools and ask for approvals here
}
println!("turn complete");
```

**Exercise 1.** The agent requests two custom tools, which are tools that your program runs. The first one takes a long time. When does the skeleton notice the second request?

*Solution.* Not until the first tool has returned. Work done inline holds up the next `try_next()`, so calls are answered one by one and incoming events go unread meanwhile. A person who is slow to approve a call has the same effect.

**Exercise 2.** The slow tool uses a blocking library, and approvals are awaited asynchronously. Where should each go?

*Solution.* The blocking tool belongs in `spawn_blocking`, and the approval belongs in `tokio::spawn`. With both moved out, the loop continues to read.

**Exercise 3.** Is the final `println!` always true? If it is not, would calling `events.stream(&session.id)` again show what was missed?

*Solution.* The message can be false, because the stream may end before the turn does. A failing `try_next()` also proves nothing about the turn. A second stream would not fill the gap, since `stream` delivers only events later than its opening. The earlier ones are in the session's history, which `events.list(&session.id).auto_pager()` reads. A lossless reconnect combines the two calls.